**Q: My understanding is that the DocuSign API won't let you just upload a file. Does Anthropic's job-post-builder skill see it that way too?**

Yes, that matches what the skill says. The DocuSign routing reference of job-post-builder, a skill in Anthropic's Small Business plugin, states that the DocuSign API does not accept file uploads. According to that reference, the API will take a document in only two ways: from a template that already exists in the account, or from a URL that it can fetch without credentials. This limitation is the background to the skill's decision to handle offer letters through DocuSign's web interface in the browser rather than through the API.